**Precision, recall and specificity in place of accuracy alone**

Precision, recall and specificity are the metrics to propose when the eval set for a Claude-powered app contains both positives and negatives, that is, cases where the condition being detected is present and cases where it is absent. They are known as the confusion-matrix metrics. For a mixed set like this, the build-eval workflow recommends them over reporting accuracy as the only figure.